The supported AWS regions for customer-owned storage on Amazon S3, a feature of Enterprise Frontier Safeguards (EFS, in beta) that stores a Claude workspace's Sealed Safety Data in your own bucket, number seven: `us-east-1` (recommended), `us-east-2`, `us-west-2`, `eu-central-1`, `eu-west-1`, `ap-northeast-1`, and `ap-southeast-2`. The setup file, a CloudFormation or Terraform file from the Claude Console, creates the bucket and its KMS key in the same AWS account and the same region. Pick carefully, because you can't change a bucket's region once it exists.